**`ErrorCode::EnforcedSpendLimitReached` (Claude API Rust SDK)**

`EnforcedSpendLimitReached` is a value of `anthropic::error::ErrorCode` that identifies an API error caused by reaching an enforced spend limit. A program tests for it through the API error's `error_code()` method, wrapping a reference to the value in `Some`:

```rust
Err(CallError::Api(error))
    if error.error_code() == Some(&anthropic::error::ErrorCode::EnforcedSpendLimitReached) =>
{
    eprintln!("Spend limit reached: {error}");
}
```

This arm belongs in a `match` on a request's result, with `CallError` imported from `anthropic`. The same comparison, with a different `ErrorCode` value, is how other specific failures are recognized.